**Decision guide: five ways to control thinking spend on the Claude API**

Thinking is the reasoning Claude does before it answers. Five controls limit what it costs, and each suits a different problem.

**Too much reasoning on each request.** Lower the effort level. At lower effort, thinking happens less often and runs for less time. Quality can drop on hard tasks, so try the levels against your own prompts before choosing one.

**A long conversation that pays for its history repeatedly.** Use prompt caching. Earlier turns and the thinking in them are billed at the cache read rate, which is set per model. Leave the thinking settings unchanged between requests, or the cache stops matching.

**Old reasoning that is no longer needed.** Use thinking block clearing, which takes thinking blocks from earlier turns out of the context. It has two costs. The reasoning in those blocks is lost to Claude, and the prompt cache misses starting at the first block that was cleared. Weigh it against caching if you rely on both.

**A firm ceiling on one request.** Set `max_tokens`. It is a hard limit that thinking and text share, so a value that is too small cuts the answer off. In a tool loop, every request carries a separate limit.

**Pacing for a whole agent task.** Give Claude a task budget, which states how many tokens the agent loop has. Treat it as a target, because it does not cap anything.

| Control | Scope | Main caution |
| --- | --- | --- |
| Effort | How much thinking occurs | Hard tasks can suffer |
| Prompt caching | Earlier turns | Settings must stay fixed |
| Thinking block clearing | Earlier blocks | Lost reasoning, cache misses |
| `max_tokens` | One request | Cut-off answers |
| Task budget | One agent loop | Target only |